To authorize cleanup work, a developer of a lab-notebook tool stored the sentence "deleting old exports is approved" in a file that the agent reads. The deletion still wasn't treated as something she had requested.

Under the `auto` permission policy in Claude Managed Agents (beta, header `managed-agents-2026-04-01`), the server weighs your intent when it evaluates a call, and intent comes from what you post in `user.message` events. Stating the request there can lead the server to allow a call that it would otherwise deny. The file's contents arrived as a tool result, and tool results, fetched webpages, MCP server responses and messages between session threads are not counted as intent. The server can still read them as part of the session, so they may influence a later decision.

Moving the sentence into a `user.message` guarantees nothing: some calls are evaluated as high-risk no matter who asks.